**Add role assignment** is the Azure portal action that gives Anthropic's service principal access to an Azure Key Vault key for Claude's customer-managed encryption keys (CMEK). Start it from the key, not from the vault:

1. In your key vault, select **Keys** and open the key.
2. On its **Access control (IAM)** tab, click **Add > Add role assignment**.
3. On the **Role** tab, select **Key Vault Crypto Service Encryption User** and click **Next**.
4. On the **Members** tab, click **Select members**, choose `anthropic-cmek-client-us`, click **Select**, then click **Next**.
5. On the **Review + assign** tab, click **Review + assign**.